**"Sampling responses from Claude beyond the max tokens limit"**

"Sampling responses from Claude beyond the max tokens limit" is a Claude Cookbook tutorial by Anthropic from May 2024, filed under Responses. It showed how to generate a response longer than the `max_tokens` limit. The method it used was a prefill technique with message continuation.